A job board wants employers' free-text postings converted into fixed fields such as title, salary range and location, and its developer plans to use a Claude Mythos model. Structured outputs in the Messages API (`/v1/messages`) fit the task, with a JSON schema that describes the fields.

One combination of settings removes the feature, so the organization's configuration should be checked first. Under Enterprise Frontier Safeguards zero data retention (EFS ZDR), an arrangement that is in beta, using a customer-managed key turns off structured outputs with Claude Fable and Claude Mythos models. All three conditions belong to the rule: EFS ZDR, a customer-managed key, and a model from one of those two families.

In general, structured outputs are rated "Yes (qualified)" for Legacy ZDR and EFS ZDR, since only the JSON schema is cached, for up to 24 hours since last use.